# Briefing: the ChargebackDesk plugin

ChargebackDesk is a plugin listed in the Claude marketplace at claude.com/marketplace/plugins/chargebackdesk. Its stated purpose is to help a user answer Stripe chargebacks and disputes before the deadline. A chargeback or dispute is a contested payment, and the response is the user's answer to it.

**What the listing claims.** The description opens: "Respond to Stripe chargebacks and disputes before the deadline: see each dispute, gather evidence from your own records and review the response." That sentence names three activities. The user looks at each Stripe dispute, collects evidence for it and reads over the response. The evidence is drawn from records that belong to the user.

**Where the response goes out.** The listing treats sending separately from those three activities. In its words, "It is sent from our website, by your tap or Autopilot." The website meant here is ChargebackDesk's. Two triggers can send the response from it: a tap by the user, or Autopilot.

**What the listing leaves open.** Autopilot appears only by name, as the alternative to the user's tap, and the listing gives no account of how it works. Stripe is the only payment service that the description mentions.